**Choosing between a string and a list for a browser result**

A plain acknowledgment such as `typed: install` fits in a string. A viewport capture has to travel as a list holding an image block whose `source` has `"type": "base64"` and `"media_type": "image/png"`. A navigation result in a real executor uses a list as well, combining text with a `browser_state` block that reports tabs, and tab-management results carry that block too. Both forms are valid values for `content` on a `tool_result` of Claude's browser use tool (`browser_toolset_20260801`).